**Setting the technical details aside, what did using Claude mean for OffDeal's bankers and its deal volume?**

Anthropic's case study of OffDeal, an AI-native investment bank, reports three business results alongside Archie, the firm's agent built on the Claude Agent SDK. Each banker managed 5 to 8 concurrent deals, with AI handling work across every phase of the deal lifecycle. Each banker also met 2 to 3 new potential clients per day, supported by AI-generated prep and materials. In the firm's first year, OffDeal closed 8 deals totaling $91M in transaction value, and it did so with a team of two bankers.